`stop_reason.event_ids` lists the pending calls on an idle event in Claude Managed Agents (beta). This Python SDK loop, placed in the event loop of the tool confirmation handler with `stop` holding the `stop_reason`, allows each one:

```python
for event_id in stop.event_ids:
    client.beta.sessions.events.send(
        session.id,
        events=[
            {
                "type": "user.tool_confirmation",
                "tool_use_id": event_id,
                "result": "allow",
            }
        ],
    )
```

Restrict it to sessions that have no custom tools and don't run in a self-hosted sandbox. A confirmation can return a 400 error if the call's own event hasn't reached the primary stream yet.